Editing a redirect URI worked last week for the author of a sailing-forecast summarizer, yet today the Claude Console refuses a similar edit. His app uses Linked billing, the beta Claude Platform OAuth feature through which customers link their organizations and Anthropic charges them for requests billed to them.

The app's status explains the difference. Last week it read **Testing**, and the Console checks a testing app for proven domains only at publish time. Now it reads **In review**. In that status, an edit is accepted only when the homepage and every redirect URI that isn't local already sit on domains that his organization has proven. Local means `localhost`, `127.0.0.1`, or `[::1]`.

The new URI is on an unproven domain, so the Console rejects it and offers no **Prove your domain** prompt. He has to hold the move until the review ends.